**Top-level effort in long cached sessions**

For an application that leans on prompt caching over a long Claude session, the top-level `output_config.effort` is a decision to make once, at the start, whenever the model lacks per-message effort. Later requests then repeat that value, since changing it can invalidate cached prefixes. A Python constant enforces this, with `client` as an `anthropic.Anthropic()` instance and `model_id` and `history` supplied by the application:

```python
SESSION_EFFORT = "medium"  # chosen at session start, never changed

response = client.messages.create(
    model=model_id,
    max_tokens=4096,
    messages=history,
    output_config={"effort": SESSION_EFFORT},
)
```